**From a PDF page to a PIL image in Python**

Getting a PDF page into image form for Claude takes four calls in the Claude Cookbook's Haiku sub-agent recipe. `fitz.open(pdf_path)` opens the document with PyMuPDF, and `doc.load_page(page_num)` fetches a single page. Rendering happens in `get_pixmap`, after which `Image.frombytes` from PIL builds an RGB image out of the rendered pixel data:

```python
pix = page.get_pixmap(matrix=fitz.Matrix(300 / 72, 300 / 72))
image = Image.frombytes("RGB", [pix.width, pix.height], pix.samples)
```

These steps repeat for each page inside the recipe's helper function, which is named `pdf_to_base64_pngs`.